Ctrl + O expands the Claude Code display to the verbose, full transcript view. The transcript is where each tool call appears, a tool being a capability Claude can invoke such as reading a file, editing, running bash, or searching the web. Opening the full view helps when you want to follow in detail what happened in the session. Keyboard shortcuts differ slightly by terminal and IDE, so press `?` for the exact list in your environment.